An air-cargo load planner runs on Claude Mythos 5.2 and names Claude Fable 5.1 as its standby. The developer expects a close relative to pick up the reasoning where it stopped.

It cannot. No model released earlier reads thinking blocks (stored reasoning) from Claude Fable 5.2 or Claude Mythos 5.2. Moving from either to Claude Fable 5.1, Claude Opus 5.5, a refusal-fallback model or another earlier model is a downgrade. The blocks are dropped as `model_binding_mismatch`, and the response is 200 whether `prefix_mismatch_behavior` is `"error"` or `"drop_block"`. On 2026-11-25 on the Claude API, Claude Fable 5.1, Opus 5.5, Sonnet 5.5, Haiku 5.5 and Opus 5 were each observed dropping Claude Fable 5.2's blocks.

A standby that keeps the reasoning has to read those blocks. Claude Fable 5.2 reads Claude Mythos 5.2's, and so does Claude Opus 5.6.